**browser_element_script.js (claude-quickstarts browser-use-demo)**

`browser_use_demo/browser_tool_utils/browser_element_script.js` is a JavaScript file in the browser-use-demo quickstart of the anthropics/claude-quickstarts GitHub repository. It implements the logic for finding elements on a page and interacting with them. According to the demo's changelog, which dates the modification to 9/23/25, the file draws on Microsoft Playwright's element interaction patterns and was inspired by Playwright's approach to reliable element targeting and coordinate calculation.